Retry logic in an e-learning company's quiz generator sends "please continue" whenever a run goes quiet. Tonight it has sent that nudge many times to a run that used up its spending allowance, and no more questions have appeared.

Nudges cannot restart it. In Claude Managed Agents, where Anthropic hosts the agent and each run is a session, a `session.status_idle` event with `stop_reason` `budget_reached` marks a session that resumes only when its budget is changed or removed. The state is not terminal, so the session can still carry on, but another `user.message` is not what resumes it.

The developer exempts `budget_reached` from the retry logic. On that stop reason the client breaks its event loop and lets a course editor decide whether to change the budget, remove it, or leave the run stopped. Budget amounts are in cents, so "500" is $5.